The Hybrid Approach in FORMS.md, part of the pdf skill in Anthropic's anthropics/skills repository, splits the fields of a non-fillable PDF form between two methods. Claude is instructed to handle every field detected in form_structure.json with Approach A, which takes coordinates from structure extraction. For the fields that extraction missed, Claude is told to convert the PDF to images for visual analysis and then apply the zoom refinement from Approach B, which means cropping a region around each field's estimated position and examining it to get precise coordinates.